A research operations manager uploaded a custom skill to cloud storage and generated a signed download link for it. Her engineer fetched the link from a terminal without trouble, but the skill never loads in the Claude Office add-in.

Anthropic's claude-for-msft-365-install bootstrap guide says this is the CORS failure that bites hardest. The add-in fetches each `skills[].url` from a browser inside the Office taskpane, so the response must allow the origin `https://pivot.claude.ai`. A presigned URL authenticates the request, but it does not grant CORS. That setting belongs to the bucket, not the URL.

Every ordinary check passes: `curl` works because it ignores CORS, the signature is valid, and the object exists. The fix is on the storage side. S3 needs a bucket CORS config, GCS needs `gsutil cors set`, and Azure needs blob service CORS rules.